**Memory migration for organizations moving Claude Desktop to Claude Enterprise**

Memory migration is something Anthropic turns on for an organization. Where it is on, the Claude Desktop move from a cloud provider to Claude Enterprise copies both memory and project memory word for word onto the same computer. Where it is off, project memory is not migrated: a migrated project begins without the memory Claude kept for it in Claude (third-party), the app on the cloud provider. **Notes from Cowork** in **Settings > Privacy > Import** doesn't include that project memory either.